A beta header is Claude Platform's opt-in mechanism for experimental features and new model capabilities that have not yet become part of the standard API. `dreaming-2026-04-21` is one example. Dream endpoints in Claude Managed Agents require it, and dreams, the jobs that reorganize an agent's memory store from past sessions, are in research preview. Other examples are `managed-agents-2026-04-01`, used for session calls, and `agent-memory-2026-07-22`, used for memory store calls.